The `max_tokens` stop reason identifies a Claude structured outputs response that was cut off by the token limit. Such a response can stop before it reaches the limit. Its output might be short, empty or incomplete, and might not match the JSON schema. Retrying with a higher limit gets the complete output. The request parameter is `max_tokens`, spelled `maxTokens` in the Java and PHP SDKs and `MaxTokens` in the C# and Go SDKs. In Python, with `response` returned by `client.messages.create`:

```python
if response.stop_reason == "max_tokens":
    print("Output was cut off. Retry with a higher max_tokens.")
```